DeepEval is a plugin listed in the Claude marketplace, at claude.com/marketplace/plugins/deepeval. The listing describes it as "Skills for adding DeepEval evaluations, tracing, datasets, Confident AI reports, and iterative improvement loops to AI applications." Its contents are therefore skills, and the things they add to an AI application fall into five areas: evaluations, tracing, datasets, reports in Confident AI, and loops for improving the application iteratively. The listing page carries an "Add to Claude" link.